To give a few named outsiders access to a Claude artifact, rather than opening it to anyone with a link, a user on a Team or Enterprise plan invites them by email, and they sign in to Claude with that invited address. The switch permitting this sits in Organization settings > Artifacts and is called Email invitations outside your organization. Having External sharing on does not activate it, and activating it does not turn External sharing on.